**Q: New to Claude Code plugins here. When I enable one and fill in its configuration dialog, where do my answers end up? One of them was an API token.**

That depends on how the plugin author declared each field. A plugin lists the values it prompts for under `userConfig` in its `plugin.json` manifest, and each field can be marked `"sensitive": true`.

Claude Code saves non-sensitive values, such as an endpoint URL, under `pluginConfigs` in your `settings.json`. Sensitive values go to Claude Code's credential store instead of that file, and the input is masked as you type. So if the author marked the token field as sensitive, the token sits in the credential store. If the field wasn't marked sensitive, the value is in `settings.json` under `pluginConfigs`.